**How top-level `cache_control` is applied on each threaded turn**

Top-level `cache_control` gets attached by the Claude API to the last cacheable block of that request's `messages`. On a message thread (beta), sending it every time makes each turn read the earlier conversation from the prompt cache and write the new turn. The thread adds no caching of its own. The field is fixed, so its value must match the create request. In this Python example, `first` is the response to the create request:

```python
second = client.beta.messages.create(
    model="claude-opus-5-6",
    max_tokens=1024,
    cache_control={"type": "ephemeral"},
    messages=[{"role": "user", "content": "Can I change the address?"}],
    thread={"type": "continue", "previous_message_id": first.id},
    betas=["message-threads-2026-08-12"],
)
```